Flipping the sort arrow in a museum's exhibit-planning tool produces an HTTP 400, but only after the curator has scrolled past the first screen of Claude Managed Agents records. Changing the number of rows causes no trouble.

The cause is a reused cursor. On Managed Agents (beta) list endpoints that support sorting, the `order` query parameter takes `asc` or `desc`. Each cursor, the opaque value sent as `page`, encodes the `order` of the request that produced it, and pairing it with a different `order` returns 400. Filters and `limit` are free to change between paginated requests.

```
?order=desc&limit=25                 first request, returns a cursor
?order=desc&limit=50&page=<cursor>   accepted: only limit changed
?order=asc&limit=25&page=<cursor>    400: order changed
```

When the curator reverses the direction, the tool should discard the stored cursor and request the list again with the new `order` and no `page` value.